Writing or debugging an integration against a company's own ERP instance is one task Claude can help with when it has the right reference material. For merchants on one e-commerce ERP, that material consists of schemas for the system's models plus documentation for both its REST and JSON-RPC APIs. Claude receives it through the Fulfil connector, whose Claude marketplace listing describes the capability under the label "Integrations."